**Q: Which values can I give a Claude Code subagent to pick its model?**

The `model` field in the subagent's frontmatter takes three kinds of value. The first is an alias: `sonnet`, `opus`, `haiku`, or `fable`. The second is a full model ID such as `claude-opus-5-5`. The third is `inherit`, which means the main conversation's model, or the spawning subagent's model when the subagent is nested.

```yaml
---
name: code-reviewer
description: Reviews code for quality and best practices
model: claude-opus-5-5
---
```

The field is optional. Without it, Claude Code follows the subagent model order, which ranks a `model` parameter passed by Claude at invocation first, then the definition's `model` field, then the `CLAUDE_CODE_SUBAGENT_MODEL` environment variable, and finally the model of the main conversation or spawning subagent.